Of the three tool versions Anthropic shipped for the Claude API on February 24, 2025, only one called for a beta header. That was the computer use tool, `computer_20250124`, which depended on `computer-use-2025-01-24`. The other two behaved as their predecessors had, but they were now independent of computer use and decoupled from its system prompt. Those two header-free versions were `text_editor_20250124` and `bash_20250124`.